User-level files are the counterpart that Claude Code offers for each of its file-based instruction methods. Anthropic's June 18, 2026 article "Steering Claude Code: when to use CLAUDE.md, skills, hooks, and subagents" states that all file-based methods have one. A user-level counterpart is loaded for every Claude Code session, regardless of which repository the user is in, and so differs from a project-level file, which concerns a given codebase.